`learning-commons-kg.md` is a reference file inside the `k12-lesson-plan-creation` skill in the GitHub repository anthropics/k12-teacher-skills. It lists, subject by subject, the sequence of calls Claude should make to the Learning Commons Knowledge Graph, a connector that supplies academic standards. Step 2 of the skill reads this file only when the Knowledge Graph tools are available. Without those tools, the file is skipped entirely and the fallback in SKILL.md Step 2 takes over. The file makes the calls mandatory when a connection exists and labels skipping them "a critical failure."